The developer of a concert-ticket marketplace wants to know, days after a buyer logged in with a Claude account, whether the address on file can still be treated as confirmed. Renewed tokens bring an address but no confirmation flag.

Signing in with Claude (a Beta Service) leaves `email_verified` out of ID tokens from a refresh, so the marketplace has to remember the answer itself. At each sign-in, it stores two things: the `email` value, and whether the ID token included `email_verified`. After a refresh whose scopes include `email`, it compares the current address with the stored one:

* **Same address:** treat it as at sign-in, verified or not.
* **Different address:** treat the new address as unverified.

For a buyer whose sign-in token had `email_verified` set to `true`, an unchanged address stays verified, while a changed one doesn't inherit that status.